A developer of a board-game café's reservation site would like the login redirect to carry almost nothing. At present the URL that sends guests to Claude holds the scope, `state`, `nonce`, redirect URI and code challenge.

Sign in with Claude, which is in beta, supports a pushed authorization request (PAR) for this. The back end sends those values directly to `auth.claude.com`, together with its client assertion, a short-lived JSON Web Token issued by the app's identity provider. In return it gets a short-lived `request_uri`. From then on the browser carries two things only: the client ID and that `request_uri`.

A public client, which has no client assertion, leaves it out. A confidential client whose sign-in starts inside a waiting app, such as a desktop or mobile app, puts the values in the URL, since the app doesn't hold the assertion that PAR needs.